Moving a Claude Managed Agents workload from a cloud sandbox to a self-hosted one narrows what can go in a session's `resources[]`. Persistent text documents kept in a memory store (public beta) still attach at session creation, exactly as before, except on Claude Platform on AWS and Claude Models on Google Cloud (Anthropic managed), where self-hosted environments have no memory store support. The `file` and `github_repository` types are not accepted. The one resource type that a `self_hosted` environment takes is `memory_store`.